An empty cell in a document review grid tells the reader nothing about why the answer is missing. To stop information being hidden that way, a reviewer can be required to label every cell that lacks a positive answer. Anthropic's claude-for-legal repository takes this approach in the corporate-legal plugin's tabular-review skill, where Claude is instructed to force one of the states `not_present`, `unclear` or `needs_review` whenever no positive answer can be produced.